**Registration endpoint and Token endpoint on the tunnel hostname**

**Token endpoint**, and **Registration endpoint** if one is used, should carry the route's tunnel hostname when browser sign-in succeeds but a Claude Enterprise MCP tunnel connector never connects. Usually Claude can't reach the token endpoint. Route the authorization server through the tunnel first, then set both fields in the Tunnel OAuth configuration with an Owner (Owner or Primary Owner). Members must connect again afterward. During a sign-in, the proxy's log should show the token request arriving and the authorization server replying.